**Environment keys (`sk-ant-oat01-...`) to replace before upgrading**

Environment keys in self-hosted Claude Managed Agents stay valid after exposure by an earlier release until you replace them. Three cases can be fixed ahead of the upgrade:

* A key was given to `cma-server-admin` in place of an ID. Search the logs for `sk-ant-oat01-...` and replace each key found.
* Your own worker held the server API key in an environment variable, where agents can read it.
* Your own workers use the `srt` sandboxing script, so sandbox code could read the environment key.

In the two worker cases, fix the exposure first.